**The Add a connector list in Claude Tag**

**Add a connector** is the list of services offered when connecting Claude Tag to an outside system, where a connector defines a system Claude can reach from Slack and the credentials it uses. The list is not the limit of what can be connected. Claude Tag can also be given access to a tool that doesn't appear in it, including a custom MCP server.